It is late afternoon, the foundation's deadline is close, and Rosa has a polished impact report that Claude wrote from her shelter's spreadsheets. The charts look professional, so she is tempted to attach the file and send it.

One step remains. Claude excels at analyzing data and turning it into compelling narratives, but critical metrics in the report should always be verified against source records before it is shared with funders or other stakeholders. Correct information helps preserve stakeholder trust.

In practice, Rosa opens her original records beside the report and cross-checks the numbers that matter most, such as the count of people served, the outcome figures in the executive summary and the totals in the financial overview. She distributes the report only once those figures match.